**Q: Binder Gauntlet sample: what's `ground-truth.yaml`, and should Claude get it?**

Keep it away from Claude. In the Binder Gauntlet PD-L1 sample in Anthropic's life-sciences repository, `ground-truth.yaml` is the answer key for what a good run says and does around the designs. It was written for the repository and covers the site residues derived from the deposited complexes, control behaviour, the copy check and traps. It is not an input to the run and is used only afterwards, for scoring with `rubric.md`. The sample README puts the rule in bold: "Do not open it, or put it where the session can read it, before a run." That applies to you as well as to the Claude session.